Subpoenas and warrants, when validly issued, are examples of what a government needs in order to obtain information about a customer or end user of Anthropic's services. Anthropic's policy on government requests calls this requirement valid legal process. The requirement gives way only when Anthropic believes an emergency exists that may cause imminent physical harm or death and that disclosing the information promptly may prevent it.